Print-ready PDF kits, and the generation pipeline that produces them, are among the topics of a talk about building an AI-powered murder mystery game business with Claude. According to the session description, that pipeline is covered at Code with Claude London, in the session whose web address reads "From idea to income: how I built an AI-powered murder mystery game business with Claude."